**Credentials for managing Claude Tag with Terraform**

*Q: New to this. What kind of key does Anthropic's Terraform provider want for the Claude Tag Slack resources, and where do I put it?*

Use an Enterprise Admin API key, and set it in the `ANTHROPIC_API_KEY` environment variable, which is where the provider reads it from.

Scopes, the permissions attached to the key, matter too:

- `read:claude_tag` is required.
- `write:claude_tag` is required in addition for applying changes.

A key meant to change a Slack channel's or workspace's settings through `terraform apply` therefore needs both scopes. These resources sit on top of the Claude Tag API, a beta that only Claude Enterprise organizations can use.